**Element references compared with pixel coordinates in browser-use-demo**

The custom browser tool in Anthropic's browser-use-demo quickstart, a Playwright-based demo in the claude-quickstarts repository, gives Claude two ways to target something on a page. One is the `ref` parameter, an identifier for a page element. The other is a coordinate parameter, a pixel position on the display.

| | Targeting by `ref` | Targeting by coordinates |
|---|---|---|
| What it identifies | An element | A pixel position |
| Effect of size changes, according to the README | Works across different screen sizes and layouts | Breaks when windows resize |

Reliability is the first of three advantages over coordinate-based automation that the demo's README lists. The second is direct manipulation of the DOM, the page's element structure. This gives structured visibility into page elements and their properties, which the README says enables precise interactions with dynamic content, hidden elements and complex web applications. The third is a set of web-specific actions, with built-in support for navigation, text extraction and form completion.

Coordinates remain a supported option, and the demo is configured with them in mind. Its display resolution is set to 1920x1080 (16:9) for optimal coordinate accuracy, and the `.env.example` file covers coordinate scaling details along with further options.

Other abilities of the tool sit beside targeting. It can scroll to a specific element or in a specific direction, and it can find and highlight text on a page. For visual information, it takes screenshots and captures zoomed regions.